While updating a software inventory for a university's IT department, Hannah came across two similar entries from Anthropic. An older note listed "Claude Code Security," and a newer request asked for "Claude Security." She needed to know whether to track them as two products or one.

They are the same offering at different stages. Claude Security, which scans codebases for vulnerabilities and drafts targeted patches, was first offered as a limited research preview under the name Claude Code Security. On April 30, 2026, Anthropic announced its public beta for Enterprise under the name Claude Security, open to all Claude Enterprise customers. Hannah merged the two rows, listed Claude Security as the name used for the public beta, and recorded Claude Code Security as the earlier name from the limited research preview.